After an event wrapped up, an operations manager wanted to tidy away the vendor lookups he had run in "Ask Your Org". He hunted for a separate place where the results might be stored and found nothing to clear.

In enterprise search, the project on Claude Team and Enterprise plans that searches an organization's connected tools, results are retained together with the chats that produced them. To delete search data, he deletes the conversation associated with it. There is an exception to keep in mind if his company is on the Enterprise plan: Enterprise organizations may have custom data retention policies that apply to all conversations, and those in the search project are included. His organization's Owner is the person to ask for the details of any such policy.